**Why a cited answer arrives in pieces**

An answer to a question about citation-enabled documents comes back from the Claude API as a sequence of text blocks, with structured citation data alongside the text. In the Claude Cookbook's support bot example, there were three blocks: an opening line, a passage backed by two citations, and a closing remark. Only the middle one had supporting references. To read the whole answer with the Anthropic Python SDK, walk through `response.content`:

```python
formatted_text = ""
for content in response.content:
    if content.type == "text":
        formatted_text += content.text
```

The references for a supported block sit in its `citations` list.